**Admin API key requirements for project tags**

The Admin API key used for project tags (beta, header `ce-project-tags-2026-10-09`) in the Claude Admin API must meet two conditions, and each failure looks different. First, the key must come from the organization that holds the projects; a key for a parent organization can make every request return `404`. Second, it must have the scope that the request needs; without it, the response is a `403` that has no error code.